Dmitri runs IT for a construction firm. He has started sketching a shared "Claude" login and a spreadsheet of which folders it should open, so that site engineers can get summaries of project documents.

Claude's Microsoft 365 connector works differently, so he can drop the shared login. Each engineer connects their own work or school account, and Claude acts as that person. What Claude can reach or change is exactly bounded by what that person's Microsoft 365 account can already reach or change.

An engineer who can open the bridge project's SharePoint site can ask Claude to summarize the documents in it. A colleague whose account has no access to that site can't reach those documents through Claude either. The same boundary holds for changes: Claude can't update a file that the connected person's account can't update.